Leftover folders from chats and Cowork tasks that Claude Desktop had no record of became eligible for deletion in v6.28899.2, released on 2026-11-19 for third-party (3P) deployments. An app that stopped during the first seconds of a task could leave such a folder behind. The waiting time was whichever retention period was longer, counted while the folder stayed unchanged. This cleanup applied when `chatSessionRetentionDays` and `coworkSessionRetentionDays` were both set.